Which issuer did an administrator ask an MCP server's authorization server to trust for enterprise managed authorization (auto-connect)? In "sso" mode it is the issuer belonging to the organization's identity provider, and in "claude" mode it is Claude's issuer for that organization. The Claude Compliance API always shows it on a request whose `outcome` is "success", but on other requests shows it only if the request may have reached the authorization server. The value is in `identity_assertion_issuer` on the `mcp_server_managed_auth_issuer_registered` activity from GET `/v1/compliance/activities`.